Rafael is adding a "load more" button to an internal page that lists Anthropic's messages to his engineering firm. The page also has a toggle between oldest and newest first, and he needs to know what to send for each click.

List Review Notices, `GET /v1/compliance/review/notices` in the Claude API's beta Compliance API, pages with a cursor. Each response holds a `data` array of notices and a `next_page` value. He omits the `page` query parameter for the first page, then passes `next_page` back as `page`:

```bash
curl -G https://api.anthropic.com/v1/compliance/review/notices \
    --data-urlencode "page=$NEXT_PAGE" \
    -H 'anthropic-version: 2026-10-21' \
    -H "Authorization: Bearer $ANTHROPIC_API_KEY"
```

When `next_page` is null, the last page has arrived. The cursor is opaque and works only with the filters and sort order of the request that returned it, so flipping the toggle means starting again without `page`.